**When the Frontend Design plugin's skill is used**

The Frontend Design plugin, an Anthropic plugin kept in the `claude-plugins-official` GitHub repository, provides a skill for generating frontend interfaces. Its README states how that skill comes into play: "Claude automatically uses this skill for frontend work." The condition named there is the kind of task, frontend work, and the use is described as automatic. The README names no particular Claude model version for this behavior.